`redacted_thinking` is a block type in Claude API responses that carries encrypted data without any text. The API can return it when some of Claude's reasoning has been redacted for safety. It goes back to the API in later requests in the same way as an ordinary thinking block. It shouldn't be confused with the empty `thinking` block that `display: "omitted"` yields. Any logic that retains only blocks whose type is `thinking` discards it silently, and the turn breaks.